**We run Claude Tag sessions in a self-hosted environment. When a session gets deleted, are our runners cleaned up too?**

No. The Enterprise plan's **Retention period for Claude Tag sessions** setting deletes the copy Anthropic stores and doesn't delete what the session left on your runners. The actions that delete Claude-side data leave those files behind as well. They can include the session's local transcript, a copy of Claude's memory, uploaded files, and repository clones.

Delete them yourself, or start the runner with `--remove-session-state`, which removes most of them when a session ends but keeps the memory copy and reused clones. To stop a later session from reading leftover files, give every session its own fresh container.